**Q: Our team uses PostHog for a lot more than charts. We've got flags, surveys, experiments, the whole lot. Is the Claude connector only good for reading analytics, or does it reach those other parts too?**

It reaches well beyond reading analytics, going by its Claude marketplace listing. The listing for the PostHog connector says you can build and manage dashboards and insights, control feature flags, and run and monitor experiments. Surveys are covered on both sides: you can create them and analyze them. For operational work, the listing names tracking errors, exploring logs, and monitoring LLM costs. All of this is described as happening through natural conversation with Claude.